**Q: I just got my first reply in the Research Desk app. Am I right that I can close the browser tab and the conversation will still be there?**

You are. In Act 1 of Anthropic's Research Desk workshop (anthropics/cwc-workshops), the head-of-research agent's reply streams in from a Claude Managed Agents session that lives at Anthropic, not in your browser. Close the tab, reopen it, and the conversation is still there.

The session is an event log: the app appends a `user.message` event when you send something, and it reads the conversation by streaming the session's events. The workshop calls that durable event log "the whole workshop in miniature."